Midway through a hackathon, a student building a board-game rules tester gets stuck on the setup. She wants an agent to run simulations on her laptop, and a mentor tells her she must opt in to something first. She asks what opting in means and why an ordinary request isn't enough.

The mentor means a beta header. On the Claude API, beta headers let a developer use experimental features and new model capabilities before they become part of the standard API. What she wants is a self-hosted worker for Claude Managed Agents: a process on her own machine that claims sessions and runs their tool calls. Prebuilt workers of this kind are in beta on every model, on both the Claude API and Claude Platform on AWS.

The header that her requests need has this exact value:

```
managed-agents-2026-04-01
```